An explicit failure is what a compatibility-only derived insight or annotation read still returns, and that remains so until the provenance of its source can be revalidated. Answers about relationships across meetings take another route: they get rebuilt from snapshots that are bounded, live and policy-authorized. Both behaviors are described in the Claude marketplace listing for Minutes Conversation Memory.